While porting a library to a new language, Aisha discovers that the old code has a real bug. She knows the fix and asks whether to apply it now.

The run1-toml difference report in Anthropic's code-migration-kit-with-claude-code faced this choice in the TypeScript port of toml 0.10.2's `encoder.py`. Python's `_dump_str` corrupts embedded control characters and crashes with IndexError on leading ones. Translation B, the scratch baseline, corrected the behavior.

The report ruled that the bug should be reproduced exactly and the correction not adopted in the port. Its reason was the final parity gate, which compares the port's behavior against the original. A "corrected" port turns every control-character scenario into noise that masks real translation errors. The report also held that the correction is right on the merits and belongs in a flagged post-parity patch. Under that ruling, Aisha would reach parity first and then ship her fix separately.